Five frames per second is the dividing line when picking a codec for Zoom RTMS video. At that rate or below, the image formats JPG and PNG are the ones to use. Above it, as with the typical 25 fps stream, the video should be H.264. This guideline appears as the video codec rule in the Zoom plugin's RTMS media-types reference, part of the anthropics/knowledge-work-plugins repository.